A freelance consultant named Aiko has just taken over a software client's LinkedIn advertising from a previous contractor. Before touching anything, she wants a single thorough look at the account, with the worst problems at the top of the list.

The ad-account-audit skill, part of the Supermetrics Ads & Marketing Analytics plugin in the Claude marketplace, is described as doing this. According to its listing, it runs a one-off review of one ad account through Supermetrics and returns findings ranked by severity, with tracking among the areas examined.

Six platforms are named: Google Ads, Meta Ads, Microsoft Advertising, LinkedIn Ads, TikTok Ads and Snapchat. Aiko's LinkedIn Ads account is on that list. The skill's scope is a single account, reviewed once. For a look across many accounts in one pass, the plugin includes portfolio-analyst instead.